`user.tool_confirmation`, `user.tool_result`, `user.custom_tool_result` and `user.interrupt` are the settle events of Claude Managed Agents: they resolve work already in progress instead of starting new work. A session that has reached its session budget accepts these four and nothing else. An event that would start new work, `user.message` for example, returns a 400 that names this list. None of the events resumes the session, which continues only after the budget is changed or removed.